**When does WorktreeRemove actually fire while I'm working in Claude Code?**

`WorktreeRemove` only concerns worktrees that your `WorktreeCreate` hook made. Three interactive actions trigger it:

* You leave a worktree session and answer Claude Code's prompt by choosing to remove the worktree.
* You leave a worktree session that you never named, Claude Code detects no changed or untracked files, and the worktree is removed with no prompt at all.
* Partway through a session, you tell Claude to exit and remove the worktree, and it does so with the `ExitWorktree` tool.

Deleting a background session that runs in the worktree fires the event as well. Cleanup by `claude remote-control` in `worktree` mode can also trigger it.